**Summarizing only a stretch of a Claude Code conversation**

*I thought compaction was all or nothing. The first half of my session was exploratory noise, but I'm attached to the rest. Is there a partial version?*

Claude Code can compact just part of a conversation, and the entry point is `/rewind` rather than `/compact`. The steps are:

1. Run `/rewind`.
2. Select a message in the conversation.
3. Choose **Summarize from here** or **Summarize up to here**.

The message you select marks where the summarized portion starts or ends. By contrast, `/compact` replaces the conversation with a structured summary, as does the automatic pass. Using `/rewind` this way is one of the ways to free space in the context window before automatic compaction runs.